# Review comments on a storage plan for Enterprise Frontier Safeguards

A platform engineer circulated a draft plan for two Claude Platform workspaces that use Enterprise Frontier Safeguards (EFS, in beta). One workspace would send Sealed Safety Data (prompts, responses, and model reasoning, encrypted in Anthropic's format) to an Amazon S3 bucket, and the other to a Google Cloud Storage bucket. The reviewer left four comments.

**Draft: "We will write a nightly script to purge expired Sealed Safety Data from S3."**
Drop this task. With S3 on Claude Platform, the customer sets up no cleanup. Anthropic deletes an object from the bucket once all of its contents are past the retention period.

**Draft: "Anthropic will clean up the Cloud Storage bucket in the same way."**
The deleting party depends on the bucket type. In Google Cloud Storage, the bucket's own lifecycle rules do the work, while in S3 on Claude Platform, Anthropic does it.

**Draft: "A Cloud Storage object is gone for good on day 28."**
Removal there has two stages. The lifecycle rules delete each object of Sealed Safety Data after it's 28 days old, and they permanently remove it at least a day later.

**Draft: "Retention is exactly 28 days, with no exceptions."**
Reword this. On Claude Platform, Sealed Safety Data stays in the customer's bucket for up to 28 days after the request is sent. The S3 workspace also needs a caveat, because old versions and some objects stay longer.